**If Claude's thinking block only shows a summary, or nothing at all, how can Claude build on that reasoning in the next turn?**

The signature handles that. Each thinking block in a Claude Messages API response has two parts. One is the readable `thinking` text, which is either a summary or empty and is never the raw thinking. The other is `signature`, which holds the complete thinking in encrypted form. A model such as `claude-opus-5-6` can pick up its earlier reasoning from that signature in a later turn, so continuity doesn't depend on what the readable part shows. To use this, add the whole response to `messages` with its thinking blocks unchanged, including the empty ones.